**Q: My Anthropic key is already exported. That should be all the claude-cookbooks RAG Promptfoo evaluation needs, shouldn't it?**

Not quite; a second key is required. Before running the Promptfoo evaluation in Anthropic's Retrieval Augmented Generation (RAG) cookbook, you must define two environment variables, `ANTHROPIC_API_KEY` and `VOYAGE_API_KEY`:

```
export ANTHROPIC_API_KEY=YOUR_API_KEY
export VOYAGE_API_KEY=YOUR_API_KEY
```

Replace each `YOUR_API_KEY` placeholder with the matching key. The cookbook lists both variables as required before running your evaluation, whether you then choose the end-to-end command or the retrieval command from the `evaluation` directory.